**Narrowing what Claude agents can reach**

Over-broad access for Claude agents can be reduced by adjusting entitlements in the systems they are connected to. Security teams and identity and access management (IAM) teams who want that control, along with a view of API keys, Model Context Protocol (MCP) server connections, and Claude usage in general, can get it from Opal Security. Its integration is built on the Claude Compliance API, and the Opal Security setup guide explains how to connect it.